Hannah, who maintains an open-source library, sped Claude Code up for a debugging session, and on the Anthropic API it moved her to Claude Opus 5.5 because her previous model couldn't run faster. The bug is fixed, she has turned the speed-up off, and she expects to be back on the model she began with. She is still on Opus 5.5.

Nothing is broken. Fast mode, the high-speed and higher-cost configuration for supported models, does not undo a model change when it is disabled. Running `/fast` again to turn it off leaves her on the current model.

Changing models is a separate step. To move to a different model, including the one she used earlier, Hannah runs:

```
/model
```